**A design document that assumes one feature too many**

The architecture draft for a bike-shop booking assistant lists two building blocks on `claude-opus-5-6`: message threads for the conversation, and a way to finish replies that get cut short. The shop's account is on Claude Models on Google Cloud (Google managed).

Only the second block is available there. Resumable Messages is in beta on that platform (header `resumption-2026-10-08`). It can return a resumption token when a response stops, and a follow-up request sends the token to continue the turn. Message threads are not offered on the Google-managed platform at all, and enabling or disabling Resumable Messages makes no difference to that.

The general rules list `thread` among the fields a resuming request can change, which may be where the assumption came from. On this platform the developer should strike threads from the draft and design the assistant without them.